**Q: Do I still need the `ce-plugins-2026-09-01` header for plugins? Also, the `set` method for a plugin's installation setting seems to have vanished from the Java SDK.**

The API no longer needs that header. Anthropic Java SDK 3.22.0 (2026-12-14) added support for plugins and plugin marketplaces outside beta, and the beta plugins methods and commands stopped sending `ce-plugins-2026-09-01`.

The method didn't disappear; it was renamed. In the SDK libraries and the CLI, the beta method and command that write a plugin's installation setting changed from `set` to `update`, which is the name they have outside beta. Replace `set` with `update` in your beta calls and in any CLI scripts.